# Design note: controlling models, spend and strictness in plugin evals

This note records the settings chosen for a recurring `claude plugin eval` job, the Claude Code command (v2.1.269 or later) that runs a plugin's eval cases and scores them.

```bash
claude plugin eval . --model "$AGENT_MODEL" --judge-model "$JUDGE_MODEL" \
  --runs 5 -j 4 --ablation with-without --threshold 0.9 --max-cost-usd 10
```

**Both models are named explicitly.** Without `--model`, the agent under test uses each case's `model`, then `ANTHROPIC_MODEL` if set, then Claude Code's default. Without `--judge-model`, the `llm` and `baseline` graders use the model for background tasks. Passing both flags keeps the choice visible in one command line.

**Run count is uniform.** `--runs 5` applies to every case in each arm, an arm being the set of runs with the plugin or the set without it. The fallback would be the case's `runs` value, else 3.

**Concurrency is moderate.** `-j` (long form `--concurrency`) accepts 1 to 8 and defaults to `1`. Parallel agent sessions share one rate limit, which is why the job uses 4.

**The baseline mode is fixed.** `--ablation` governs scoring against the no-plugin baseline and accepts `none` or `with-without`. Left unset, the mode is decided case by case.

**Pass mark and budget.** `--threshold` takes a value from 0 to 1, defaults to `1.0`, and makes the command exit 1 when any case falls below it. `--max-cost-usd` has no default limit. Once spend reaches the amount, the command stops before starting the next run, reports partial results, and exits 2.